Before a board meeting, a hospital operations analyst needs to defend a slide that ranks his state against its neighbors on respiratory illness. A board member will want to know who did the arithmetic and where it can be checked. The analyst got the figures from the PopHIVE plugin for Claude, and its marketplace listing addresses both points. It says that every level, trend, rank and correlation is computed server-side, meaning the calculation happens on the server. Each result, the listing says, comes with full provenance, caveats and a deep link to the matching chart on pophive.org. He can put the caveats in the slide's footnote and give the board member the link to open the chart directly.